The `claude-pr-steward-watching` label marks a GitHub pull request that PR Steward is watching. PR Steward is Anthropic's agent for failing checks, merge conflicts, and review feedback, in public beta on Claude's Team and Enterprise plans. For as long as it watches a pull request, it pushes commits and replies to comments without asking first, and the label is present on that pull request.